**There is no auth field on an MCP server declaration**

An agent's `mcp_servers` entries in Claude Managed Agents carry `type`, `name` and `url`, with no place for a token. Authentication to an MCP (Model Context Protocol) server has exactly one route: a credential in a vault, attached to the session with `vault_ids`. The platform picks the credential by URL and adds the token on its own when the agent connects. The credential's type is `mcp_oauth` or `static_bearer`, and the key that links it to a server is `mcp_server_url`.